**Where institutional knowledge lives when AI writes the code**

Handwritten code and tests, with documentation produced only after the main development, mark the traditional software development lifecycle (SDLC). Once AI is generating the tests and code, what an organization knows is kept in a versioned, machine-readable form instead. The two containers for that knowledge are `CLAUDE.md` files and skills, and this arrangement is the Build stage of the AI-native SDLC in Claude Academy's playbook.